**`ClaudeAgentOptions.env` with end-user attributes (Python Claude Agent SDK)**

`ClaudeAgentOptions.env` passes environment variables to the Claude Code CLI process that the Python Claude Agent SDK runs, merged on top of the inherited environment. Placing `OTEL_RESOURCE_ATTRIBUTES` there, next to the OpenTelemetry exporter configuration, attaches the requesting user and tenant to every span and event from one request. Here `request` is the incoming request object from the web framework, and `quote` percent-encodes each ID.

```python
from urllib.parse import quote

options = ClaudeAgentOptions(
    env={
        # ... exporter configuration ...
        "OTEL_RESOURCE_ATTRIBUTES": f"enduser.id={quote(request.user_id)},tenant.id={quote(request.tenant_id)}",
    },
)
```